Moving a search-enabled workload from the Messages API to Claude Managed Agents changes what you configure. An agent gets web search by default through its agent toolset, but three options are absent there: `max_uses`, `citations` and `cache_control`. A Messages API request, by contrast, has search only once you add it to `tools`. The thing you add is a `web_search` tool, and it is also the place for domain lists, `user_location` and the `max_uses` cap.